**Briefing for Legal Leadership: Receiving a Feature Risk Assessment**

**Subject:** Documents produced by the `feature-risk-assessment` skill in the product-legal plugin of Anthropic's claude-for-legal repository.

**Why one has arrived.** The skill is not meant for every feature. A launch review, the plugin's broader check, is all that most features receive. A feature risk assessment is the deeper look at a single feature or product area.

**Your role.** The skill frames the decision and does not make it. Choosing among the options is left to a person with authority.

**Bracketed tags on citations.** Citations carry tags that record their origin, and Claude is instructed never to remove or merge them, because the decisionmaker has to be able to see which citations need checking first. The skill says that tags containing `verify`, namely `[web search — verify]` and `[model knowledge — verify]`, mark citations with higher fabrication risk. Those come first in the checking order.

**Gaps in research.** Under a rule named "No silent supplement," a query to the configured legal research tool that yields few or no results for the needed regime or precedent should lead Claude to report its findings and stop. It is told not to draw on web search or model knowledge to close the gap unless it asks first. Accepting lower-confidence sources is a lawyer's decision.

**Sharing it more widely.** The assessment opens with a work-product header. When the document is going to someone outside the privileged loop, such as readers of a broadly-shared ticket, the skill tells Claude to remove the header from that externally-facing copy alone and to keep the privileged original in the matter file.